**Avoiding retyping the same instructions in the browser**

Someone who keeps giving Claude in Chrome the same directions can store them once and call them up later by entering "/" in the extension's side panel. Earlier, this job was done with shortcuts, which now function only for Team and Enterprise users in the classic side panel. The feature to use for saved, reusable instructions today is a skill.